**`autoMode.classifyAllShell` at its default of `false`**

`autoMode.classifyAllShell`, a Claude Code setting that requires v2.1.193 or later, defaults to `false`. At that value, auto mode turns off some allow rules that could run arbitrary code, including tool-wide rules such as `Bash(*)` and interpreter or shell-wrapper prefixes such as `Bash(python *)`. Other shell allow rules stay on. A command that matches one of them, such as `Bash(git push *)`, can skip the auto mode classifier, and a destructive argument the prefix didn't anticipate can then run without review. The key works differently in a Code Mode session.